**How to run a cloud cost anomaly report in Claude Cowork**

These steps follow Claude Academy's 10-minute Engineering use case for Claude Cowork. The result is a report on where the cloud bill rose, why, and who owns the fix.

1. **Connect your tools.** Add a connector, a direct link between Claude and one of your systems, for every tool Claude should use: Snowflake, Datadog and, if you want it, GitHub. You decide the permissions and access.

2. **Fill a working folder.** Three files go into a single folder: the billing CSV, your tag-to-team mapping, and last month's report. A folder named `Infra / cloud-cost / 2026-04` might hold `aws-cur-2026-04.csv`, `tag-team-map.csv` and `2026-03-anomaly-report.md`.

3. **Grant access.** In the Claude desktop app, give Claude access to that folder. The files supply the baseline and the ownership map, and Claude writes the finished anomaly report back into the same folder.

4. **Create a project from the folder.** Doing so carries your thresholds and your known-okay exceptions from one month to the next.

5. **Send the prompt.** With the folder selected in Cowork's chat bar, paste this:

```text
Compare this month's AWS costs to the trailing three-month average by service and tag:team. Flag any line more than 20% over trend, trace each to the workload or change behind it, and write the cost-anomaly report with an owner and recommended action for every item. Put a one-line summary for the infra channel at the top.
```